An empty search of the audit log doesn't prove that a Claude Tag session still exists. When an Enterprise plan organization with the Compliance API enabled deletes a session through the API's beta delete endpoint, the deletion may show up in the organization's audit log, but it can also succeed with no matching entry. The activity to look for, reading the log through the same API, is `ccr_session_deleted`.